**Are "Claude" and "Claude Code" the same thing? And what's a harness?**

*I've built on language models before, and I keep seeing Claude Code called a harness. Where does the model end and the product begin?*

Claude is the model, and Claude Code is the harness that the model runs inside. An agentic harness is the combination of tools, context management, and execution environment that turns a language model into a capable coding agent.

In the case of Claude Code, the harness supplies five things: file access, shell execution, permission gating, memory loading, and the loop that chains actions together. So when a file is opened, a shell command runs, or an action is held for permission, the Claude Code harness is providing that capability around the model.